**Why a CSV export of a Google Sheet has only one sheet**

A CSV pulled from a multi-sheet Google Sheets file covers just the first sheet, because that is what the `text/csv` target returns. Five other targets exist for spreadsheets: tab-separated text (`text/tab-separated-values`), PDF (`application/pdf`), zipped HTML (`application/zip`), OpenDocument (`application/vnd.oasis.opendocument.spreadsheet`) and .xlsx (`application/vnd.openxmlformats-officedocument.spreadsheetml.sheet`). The endpoint that takes these values is `files.export` in the Google Drive API v3, as documented by the google-drive-api skill in Anthropic's claude-tag-plugins repository.